Either answer about health data has a consequence during setup for offering Enterprise Frontier Safeguards (EFS) on Claude Platform. An organization that handles it is denied EFS, while one confirmed free of it gives up HIPAA readiness. The Verification Portal may supply a way forward by creating or linking a different organization for customer use, where setup then continues. Lacking that, a company whose organization handles such data halts and consults its Anthropic account team. The data in question is protected health information (PHI).